Claude in Academy, the Team and Enterprise organization setting, removes only Claude's features from Claude Academy when it is off. The organization's users then can't use Ask Claude, Chat with Claude, Visualize, Quiz me, or Knowledge checks. Claude Academy itself stays open to them: they can still sign in, take courses, and earn completion badges.